**`retrieve`, `list` and `delete` on `spend_limits()` (Anthropic Rust SDK)**

`client.beta().organization().spend_limits()` in the Anthropic Rust SDK includes three beta methods for reading and removing organization spend limits. `retrieve(SpendLimitRetrieveParams)` sends `GET /v1/organizations/spend_limits/{spend_limit_id}` and returns one `BetaSpendLimit`. `list(SpendLimitListParams)` sends `GET /v1/organizations/spend_limits` and returns `Page<BetaSpendLimit>`. `delete(SpendLimitDeleteParams)` sends `DELETE /v1/organizations/spend_limits/{spend_limit_id}` and returns `SpendLimitDeleteResponse`. Each return type is what the awaited call produces.

```rust
// r: SpendLimitRetrieveParams, l: SpendLimitListParams, d: SpendLimitDeleteParams
let one = client.beta().organization().spend_limits().retrieve(r).await;
let page = client.beta().organization().spend_limits().list(l).await;
let deleted = client.beta().organization().spend_limits().delete(d).await;
```